**Cancelling with money left over**

Having finished his novel, Walter plans to cancel his Claude Pro subscription and perhaps delete his account. He still has a prepaid balance for extra usage and expects it to be returned to his card.

That balance is made of usage credits, the pay-as-you-go option on Claude Pro, Max, and Ultra, and usage credit purchases are non-refundable. This holds even if he cancels his subscription or deletes his account. Credits he has already used are never refunded. Exceptions apply where local law requires them, or in cases of fraud.

Separately, credits bought directly from Anthropic are refunded in four account changes: upgrading to Team in place, moving a personal account to an organization, closing it with the **Start fresh** option, or its closing at a domain claim deadline. An ordinary cancellation like Walter's is not among them.